A purpose-built test recording for the Claude API's preserved-thinking check needs two properties: its assistant turns hold `thinking` blocks, and its requests otherwise match production exactly. Giving the conversations tasks that demand reasoning is one way to obtain the blocks. The other changes a single setting during capture and nothing else. On Claude Fable 5.2 that means sending `"max"` as the value of `output_config.effort`:

```json
{"output_config": {"effort": "max"}}
```